Data retention is a condition of using `claude-opus-5-6`. Claude Opus 5.6 needs 30-day data retention, with one exception: an organization that is eligible to use this model with zero data retention. When a Claude API request doesn't meet the requirement, the API answers with a 400 error. Two groups should look at the model-specific data retention requirements before anything else: organizations that use zero data retention, and those that reach the model through a cloud platform.